A processing pipeline can be tuned closely to its use case when it receives just one category of request. It can carry prompts, tools or a whole workflow chosen for that category. Applications built with the Claude API get this benefit by categorizing each input and forwarding it down a single path while the other paths stay unused for that input. Single-path forwarding is the key idea of a routing workflow.